**Four stages of a tunnel update without `helm upgrade`**

Edit, render, deploy, watch: those stages update a Claude Enterprise MCP tunnel that was installed with `kubectl apply` or Kustomize. The edit goes in `values.yaml`. Rendering is the job of `helm template`, run in that file's directory against the verified chart version and digest. For the default name `mcp-tunnel`, the render, deploy and watch commands are:

```bash
helm template mcp-tunnel \
  oci://us-docker.pkg.dev/anthropic-public-registry/charts/tunnel:<chart-version>@<chart-digest> \
  -n mcp-tunnel \
  -f values.yaml > rendered.yaml
kubectl apply -f rendered.yaml
kubectl -n mcp-tunnel rollout status deployment/mcp-tunnel
kubectl -n mcp-tunnel get pods -l app.kubernetes.io/component=gateway
```

Kustomize can replace the `kubectl apply` line.